**How to format and price the numbers in a TRES-vs-DeBank report**

These steps follow the `tres-asset-balance-validation` skill of the TRES Finance plugin for Claude Code, which checks TRES wallet balances against DeBank.

**1. Format token amounts.** Use at most 3 decimal places. Amounts of 1,000 or more get comma separators (`846,492.356`), amounts below 1,000 get 3 decimals (`0.386`), amounts below 0.000001 use scientific notation (`3.54e-07`), and null or missing values show an em dash.

```javascript
function formatAmount(n) {
  if (n === null || n === undefined) return '\u2014';
  if (Math.abs(n) < 0.000001) return n.toExponential(2);
  if (Math.abs(n) >= 1000) return n.toLocaleString('en-US', {minimumFractionDigits: 2, maximumFractionDigits: 3});
  return n.toFixed(3);
}
```

**2. Take one price.** Use DeBank's token price for both the TRES column and the DeBank column. Matching amounts then give a fiat delta of $0, and a nonzero delta is the actual USD value of the amount discrepancy. Do not use TRES `fiatValue` for one column and DeBank's price for the other, because the deltas mislead when the two systems price a token differently.

**3. Compute the fiat figures.**

```python
price = debank_token['price']  # single source
tres_fiat = tres_amount * price
debank_fiat = debank_amount * price
delta_fiat = abs(tres_amount - debank_amount) * price
```

For a DeFi position token, take the price from `debank_asset_token['price']` and put `tres_aggregated_amount` in place of `tres_amount`.

**4. Display the fiat values.** Put them in parentheses next to every token amount, as in `846,492.356 ($17,562.21)`, and next to every delta %, as in `5.33% ($81.21)`. The format is `($X,XXX.XX)`, always with 2 decimal places and comma-separated thousands. Omit a null or missing fiat value entirely instead of printing empty parentheses.